Rather than signing in with a company login, Lars starts Claude's coding assistant with a key that his platform team generated for him. His employer has signed Anthropic's Business Associate Agreement (BAA), and he heard that a coworker's terminal setup is covered, so he assumes his is too.

How he authenticates changes the answer. Claude Code used with a Claude Console API key is eligible under the BAA only with zero data retention (ZDR) enabled, and ZDR is for qualified accounts. Lars needs to confirm that ZDR is enabled before counting his sessions as covered. His coworker uses Claude Code in the terminal via Claude Enterprise sign-in, which has a second route: it is also eligible when the Primary Owner has applied the HIPAA configuration to Claude Code (local mode) and Cowork (local mode). That route does not apply to a Claude Console API key.